**`clear_at` in hand-written transcripts**

`clear_at: "next_user_message"` (beta header `mid-conversation-system-clear-at-2026-08-21`) makes a Claude Messages API system message render only while no user message follows it. In history authored by the developer, such as few-shot examples or a transcript imported from another system, a message with an assistant turn and a user message after it never renders at all. Leave `clear_at` unset if the model should read the text, and it renders on every request. Otherwise omit the message. The advice is limited to self-written history: when resending a conversation with the thinking blocks Claude returned, preserve every message exactly, including `clear_at`.